**Q: I saw something called Lena in the Claude marketplace. What is it, and who is it meant for?**

Lena is a plugin made by Extuitive and listed in the Claude marketplace at claude.com/marketplace/plugins/extuitive. Its listing describes it as the AI connector for performance marketers and creative strategists who run paid social advertising on Meta, meaning Facebook and Instagram. The listing names three jobs that Lena handles from a single conversation: managing ad accounts, launching campaigns and understanding creative, that is, the images and videos used in ads. The intended users are therefore people who buy Meta ads or plan the creative behind them. The listing has an "Add to Claude" button.